No API keys need to be copied when connecting Claude to a TestChimp project. The reason is the sign-in method, which is OAuth: the user chooses the project on the consent page as part of signing in. This is how authentication works for TestChimp MCP, the QA platform for coding agents listed in the Claude marketplace.